# Code review: fetching the second page of role permissions (Claude API, bash)

A teammate submitted this script for the Claude API's List Compliance Role Permissions endpoint. `NEXT_PAGE` holds the `next_page` value from the first response.

```bash
DECODED=$(echo "$NEXT_PAGE" | base64 --decode)
curl "https://api.anthropic.com/v1/compliance/organizations/$ORG_UUID/roles/$ROLE_ID/permissions?page=$DECODED" \
    -H "Authorization: Bearer $ANTHROPIC_COMPLIANCE_API_KEY"
```

**Comment 1: don't decode the token.** The value in `next_page` is an opaque pagination token. Clients should not parse or interpret it, since its format may change without notice. The `page` query parameter takes the token as the previous response delivered it.

**Comment 2: add the version header.** The endpoint lists `anthropic-version` as a string header and `x-api-key` as an optional string header. Only the second is marked optional, and the script omits both. Anthropic's curl example for this endpoint sends `anthropic-version: 2026-10-21`.

**Comment 3: authentication matches the example.** Anthropic's example also passes `$ANTHROPIC_COMPLIANCE_API_KEY` as a Bearer token in the `Authorization` header, so that line can stay.

**Comment 4: check before asking for more.** The response's `has_more` boolean says whether records exist beyond the current result set, and `next_page` can be null. The script should request another page only when `has_more` is `true`.

Revised request, to be run after that check:

```bash
curl -G https://api.anthropic.com/v1/compliance/organizations/$ORG_UUID/roles/$ROLE_ID/permissions \
    --data-urlencode "page=$NEXT_PAGE" \
    -H 'anthropic-version: 2026-10-21' \
    -H "Authorization: Bearer $ANTHROPIC_COMPLIANCE_API_KEY"
```

Here `-G` keeps the request a GET and places `page` in the query string.